**Q: We're attaching our own key to an Anthropic Workspace on Claude Platform on AWS. Where's the separate value for key validation that other organizations put in their key setup?**

Claude Platform on AWS has no separate validation value. According to the documentation of the `anthropic_workspace` Terraform data source, the required key configuration in the integration guide for customer-managed encryption keys (CMEK) includes a separate value used during key validation, unless the organization is on Claude Platform on AWS. On that platform, your organization's own key is validated against the Workspace's own `compartment_id`, the identifier of its encryption compartment, at the moment the key is attached. If your key policy uses the compartment condition, add that `compartment_id` value to the policy before you attach the key.